Four buckets, four different labels: that is what a developer at a furniture-assembly help service sees after a week of connecting company storage to Claude. She needs to know which bucket is in use and which ones need work.

These are Claude Console statuses for customer-owned storage with Enterprise Frontier Safeguards (EFS, in beta). They appear under **Storage destinations** on the Data retention page, and they apply to both Amazon S3 and Google Cloud Storage buckets.

| Status | What it tells her |
| --- | --- |
| **Needs setup** | **Test setup** hasn't passed for the bucket. |
| **Ready** | **Test setup** passed, and no workspace uses the bucket. |
| **Active** | A workspace is set to use the bucket. |
| **Failed last check** | The bucket didn't pass its most recent check. |

**Ready** and **Active** differ in whether a workspace uses the bucket. The buckets marked **Needs setup** and **Failed last check** are the ones to work on.